**Q: Experienced DevOps person here. I'd like Claude Code to run in CI for pull request reviews and issue triage. Some of our repos are on GitHub, others on GitLab. What are the options?**

Claude Code has an integration for each host. The GitHub Actions integration runs Claude inside your CI pipeline, and its typical uses are automated PR reviews, issue triage, and scheduled maintenance. That covers both jobs you named for the GitHub repos.

For the GitLab repos, use the GitLab CI/CD integration. It is the GitLab counterpart of the GitHub Actions integration: it does the same thing there and is the choice for CI-driven automation on GitLab.